After a dynamic workflow run requests a large number of agents and then ends in an error on a self-hosted Claude Managed Agents server, one thing to check is the run's total agent allowance. A run can start 1000 agents by default, and requesting more is an error. A server on `store.backend: memory` can raise the allowance to 2000, while one on `store.backend: postgres` can go to 10000. The value, which can't be under 1, lives in `workflows.max_agents_per_run` (`CMA_WORKFLOWS__MAX_AGENTS_PER_RUN`).